**"Always allow" for a site that the sandbox blocked**

"Always allow" is the choice in Claude Code that keeps permitting a site after the sandbox has blocked it. Version 2.1.359 (January 5, 2027) changed where that choice is stored: it began being saved in the user's own user settings. As a result, a site allowed this way is allowed in all of that user's projects, and not just in the one where the choice was made.